**Q: I get that the boolean flags on MCP tools might be wrong, but the title is just a label, so that part at least is reliable, right?**

No, the title gets no exemption. In the Model Context Protocol (MCP) specification, version 2026-07-28, every property of `ToolAnnotations` (the object in a tool's optional `annotations` field) is a hint. None of them is guaranteed to give a faithful description of what the tool does, and the specification explicitly includes descriptive properties like `title` in that warning.

A tool whose `annotations.title` reads "Resource Finder" is therefore not guaranteed to do only lookups, just as `readOnlyHint: true` does not guarantee that the tool leaves its environment alone. When the annotations come from an untrusted server, a client should never use them, title included, to make tool use decisions.